Last month's spending total for the "Lift maintenance" project at a ski resort looks too low, and the report holds an unfamiliar ID beginning with `chan_`. The team had upgraded the project. A classic project bundles chats and carries a `claude_proj_` ID. Upgrading it creates a project with its own `chan_` ID, and the classic project keeps the ID it had. Claude Platform's usage and cost reports (beta, header `analytics-usage-cost-2026-08-24`) can therefore list the project under both IDs.

A filter that names only one ID can miss usage under the other, so `claude_project_ids` needs an entry for each:

```
claude_project_ids[]=claude_proj_...
claude_project_ids[]=chan_...
```

A report row's `claude_project_id` supplies an ID to use. In cURL, add the `-g` option so that the brackets are sent as written.